**Copy-in directories in the assistant-ui × Claude Managed Agents quickstart**

`components/assistant-ui/`, `components/ui/`, `components/icons/`, `hooks/` and the file `lib/utils.ts` are the third-party parts of the assistant-ui × Claude Managed Agents quickstart, which lives at `managed-agents/assistant-ui` in the GitHub repository anthropics/claude-quickstarts. They are assistant-ui copy-in components, meaning files from the assistant-ui frontend library that are placed directly into an app's source tree. The quickstart itself is a spreadsheet analyst in a chat window, with assistant-ui serving as its whole frontend.